**A pairing conversation: partial replies and webhooks with Claude Managed Agents in Go**

Mira was adding a chat panel to a Go application built on the beta Managed Agents API, and she brought her questions to Tomás.

*Mira:* I want the panel to show the agent's reply while it is still being written. Must I stitch fragments together myself?

*Tomás:* The Anthropic Go SDK does the stitching. The feature is called live previews. You ask for deltas of `agent.message` when you open the session's event stream, using the `EventDeltas` field.

```go
stream := client.Beta.Sessions.Events.StreamEvents(ctx, session.ID, anthropic.BetaSessionEventStreamParams{
    EventDeltas: []anthropic.BetaManagedAgentsDeltaType{"agent.message"},
})
defer stream.Close()

var acc anthropic.BetaManagedAgentsEventAccumulator
for stream.Next() {
    event := stream.Current()
    acc.Accumulate(event)
    // on an event_delta: acc.AgentMessageText(event.EventID) is the text so far
}
if err := stream.Err(); err != nil {
    panic(err)
}
```

*Mira:* Should `Accumulate` receive only the deltas?

*Tomás:* Give it every event. Then, whenever an `event_delta` arrives, `acc.AgentMessageText(event.EventID)` hands back all the text of that message so far, so the panel can redraw from that one string.

*Mira:* We also have an HTTP endpoint for Managed Agents webhooks. How does it check a request's signature?

*Tomás:* One call covers verification and parsing. Pass it the raw request body and the headers:

```go
event, err := client.Beta.Webhooks.Unwrap(rawBody, r.Header)
```

It checks the signature using `ANTHROPIC_WEBHOOK_SIGNING_KEY`, so that key has to be set for the service. What comes back is the parsed event, and your handler switches on `event.Data.Type` to decide what to do with it.